**The On-Call Kit and one of its test fixtures**

Anthropic's On-Call Kit, published on GitHub as anthropics/oncall-kit, is the kit behind a blog post on building a CI on-call with Claude. It consists of playbooks, templates and a guided setup that drafts those playbooks from a team's own incident history, including alert threads. Claude's jobs are described in skills, which are markdown instruction files that each cover one task, such as triaging an alert or writing a handoff. Skills name capabilities (the metrics source, the log store, the pager, the code host) rather than vendors, and a generated file, `STACK.md`, maps each capability to the tool that a channel has connected. The repository is a reference implementation that is not maintained and takes no contributions.

Among its files is `test-fixtures/corpus/threads/INC-2013.md`, a made-up incident thread labelled as a fictional test fixture and dated 2026-05-10. It shows a short investigation from alert to resolution. A bot announces that `mq-depth` is firing, and a fictional engineer, Priya Shah, responds. She first suspects slow upstream CI, then discards that idea once pipeline durations turn out to be normal.

Three checks follow. She consults the `mq.depth` panel, runs `grep 'lease\|lock' coordinator.log` against the coordinator's logs, and looks in the releases feed for any deploy that touched the coordinator in the window. The thread then names a cause, a giant pull request that serialized batches while queue depth grew, and a remedy, splitting the batch config. Shah closes the incident at the +29m mark, reporting that the metrics have returned to baseline.